**Git won't touch the checkouts on my Claude Code self-hosted runner. The directories belong to another user. Fix?**

Git refuses to operate on checkout directories owned by a different uid than the runner process. Add a `safe.directory` entry to the system git config in your runner image's Dockerfile:

```dockerfile
RUN git config --system --add safe.directory '*'
```

Because the command uses `--system`, the setting applies regardless of which user the runner process runs as. You need this line when the owner of the checkout directories and the runner's uid differ. It applies to runners in Claude Code self-hosted environments, which are in public beta on Team and Enterprise plans.